"Can you show us when the model provider's staff looked at our data?" A buyer puts this question to a vendor of construction-bid software, whose only answer so far is a spreadsheet of support tickets.

The vendor is setting up Enterprise Frontier Safeguards (EFS) for its customers on Claude Platform, and that setup brings the relevant record with it. Turning on EFS for a workspace also turns on Access Transparency there, a feature that records when Anthropic personnel access covered data.

Two details shape what the vendor can tell the buyer. First, the change is permanent: once Access Transparency is on for that workspace, it stays on. Second, recording may not start at once. For up to 2 hours after it turns on, Access Transparency might record nothing, so the vendor shouldn't describe that opening window as recorded or read an empty record from it as proof of no access.